Differential accessibility analysis between groups such as control and treatment needs a second CSV beside the samplesheet, according to the bio-research plugin's reference for nf-core/atacseq 2.1.2 (anthropics/knowledge-work-plugins). Its header is `sample,condition`, and rows such as `CONTROL,control` and `TREATMENT,treatment` map sample names to conditions. A `deseq2/` directory shows up among the outputs when this design file is supplied, and the option that supplies it is `--deseq2_design`:

```bash
--deseq2_design design.csv
```